**Q: I'm fine with my team browsing websites in Claude Desktop's Browser pane, but I don't want Claude itself reading or clicking around on them. Is there a setting that only restricts Claude?**

There is. Set the managed setting `browserExternalPageTools` to `"disabled"`:

```json
{
  "browserExternalPageTools": "disabled"
}
```

Claude then can't use tools to read or act on external pages in the Browser pane. Users can still go to external sites themselves, and local dev server previews in the Code tab are unaffected. The effect is broader in Cowork and chat, where Claude can't use its tools on pages in the built-in browser, including localhost pages. To block external sites for users as well as Claude, use `disableBrowserExternalNavigation` instead.